Three steps stand between a customer and approval when eligibility is required. You, the company serving Claude, run the eligibility check on your own systems. You then mark as eligible the customer's user profile, the API record that lets Anthropic tell that customer's requests apart. Finally, Anthropic either approves it or declines it. This sequence is the usual way for customers to get Enterprise Frontier Safeguards (EFS) through you while it is in beta, and it doesn't apply if Anthropic told you that your customers apply directly.